# Review comments on a draft admin guide for Claude Desktop on 3P

A colleague drafted four statements about credentials in Claude Desktop on third-party (3P). Each needs a correction.

> "The gateway key from managed configuration is looked up on every request."

The timing is wrong. A credential delivered through managed configuration, for example `inferenceGatewayApiKey` or `inferenceBedrockBearerToken`, is read at launch from the OS preference store or registry, and the app holds it in memory.

> "Credential-helper output is kept until the app quits."

Its lifetime comes from `inferenceCredentialHelperTtlSec`. The app holds the output in memory for that many seconds, discards it, and fetches it again.

> "Plugin server sign-ins are always encrypted, so other programs can't read them."

Please remove this line. For a sign-in outside **Code**, any program running under the user's OS account can read the OAuth tokens. On Windows and Linux they are in an unencrypted `.credentials.json` file under `plugin-mcp-auth/` or `connectors/*/plugin-mcp/` in the application-data directory. On macOS they go to the login keychain, or to that file if the keychain rejects the write. The guide should also say that a sign-in in **Code** puts its tokens in Claude Code's own credential store.

> "A plugin setting marked sensitive is encrypted on every platform."

A plugin can ask the user for a value that it marks as sensitive, such as an API key, but the mark doesn't guarantee encryption. A value entered in **Code** is kept in Claude Code's own credential store, which differs by platform:

- **Linux**: an unencrypted file.
- **Windows**: an unencrypted file by default.
- **macOS**: the login keychain, or that file if the keychain rejects the write.